How large a visual should be on a pitch deck slide depends on its type. A table spans the entire width of the section assigned to it, while a chart takes up a substantial share of its area. For an image, context decides the appropriate size, but thumbnail size is ruled out in every case. These are the minimum sizing principles in the formatting standards reference of the pitch-deck skill, which belongs to the Pitch Agent plugin in Anthropic's anthropics/financial-services repository.